After six months on a compression feature, a software lead named Devon suspects parts of it are new enough to protect. The evidence is scattered across a code repository, design documents, tickets and team chat, and rewriting it all from memory seems wasteful.

The listing for Lightbringer, a patent and invention management plugin in the Claude marketplace, addresses this case. It says that because Claude can use all of a user's connected tools in one conversation, Claude can pull in engineering work already done, specifically code, design docs, tickets, and chat, and help capture the inventive parts straight into Lightbringer. For Devon, this depends on those tools being connected to Claude alongside his Lightbringer organisation. He then asks Claude, in a single conversation, to gather the work and help record the inventive parts in Lightbringer.